Workload authorization grants (WAG), a by-request beta in Claude Managed Agents on the Claude API, fit agents that don't act for any one user. An agent that triages all new support tickets is an example: with WAG it calls the MCP server under its own identity. The choice changes when an agent acts for a specific person, such as reading that person's email. In that case, store the user's token in a vault, the Managed Agents resource that holds credentials, and don't use WAG.